**`Dreams.Get` and `Dreams.List` in the Anthropic Go SDK**

`client.Beta.Dreams.Get` retrieves a single dream. It takes a context, a `dreamID` string and `anthropic.BetaDreamGetParams`, calls GET /v1/dreams/{dream_id}, and returns `*anthropic.BetaDream`. Its companion, `client.Beta.Dreams.List`, needs only a context and `anthropic.BetaDreamListParams`. It calls GET /v1/dreams and returns `*pagination.PageCursor[anthropic.BetaDream]`. Both are beta methods, and both also return an error.

```go
var query anthropic.BetaDreamGetParams
dream, err := client.Beta.Dreams.Get(ctx, dreamID, query)

var params anthropic.BetaDreamListParams
page, err := client.Beta.Dreams.List(ctx, params)
```